**What does `initial_events` tell me when I read a deployment with the Anthropic Terraform provider?**

It lists the events that are sent to each session immediately after that session is created. In the Anthropic Terraform provider (`anthropics/anthropic`, in public beta), the `anthropic_beta_deployment` data source reads a deployment, which is a configured instance of an agent bound to an environment, credentials, initial events and an optional schedule. Its `initial_events` attribute is a read-only list of attribute objects. The nested schema has three attributes, all read-only: `system_message`, `user_define_outcome` and `user_message`. The first holds system content blocks to append, the second holds a task specification with a grading rubric, and the third holds the content blocks of a user message.